**What success looks like for an EKS pod**

A developer who has just exchanged a pod's projected Kubernetes token with the Claude API can judge the outcome by two values in the reply. One is a credential that starts with `sk-ant-oat01-`, and the other is a number of seconds. The credential is returned as `access_token` and the number as `expires_in`. A failed Workload Identity Federation exchange can instead produce an opaque `401` `authentication_error` with the message `Authentication failed`.